**Q: Say two vendor bills come in but I never installed the skill that processes them. Do they fall through the cracks?**

They shouldn't. When the skill meant to receive a handoff is not installed, the inbox-manager skill in Anthropic's Small Business plugin tells Claude to name the missing skill and keep the item, neither dropping it nor pretending it was handled. In the skill's example, `ap-processor` is missing, so the bills stay in the "needs you" bucket with due dates pulled out:

```
2 vendor bills came in (Ferguson USD 1,847, Sid Harvey USD 612). ap-processor isn't
installed, so I've left them in "needs you" with the due dates pulled out.
```

The owner can then decide whether to install the skill or handle the bills by hand.